`phone:read:call_recording` is a Zoom Phone granular OAuth scope that covers two endpoints in the Recordings group: "Get recording by call ID" and "Download a phone recording". The Zoom plugin's `granular-scopes.md` reference, part of anthropics/knowledge-work-plugins, lists the same three forms of it for both endpoints, one without a suffix and two with:

```
phone:read:call_recording
phone:read:call_recording:admin
phone:read:call_recording:master
```